An incident-triage agent on Claude Managed Agents calls an MCP tool that sometimes returns enormous log dumps. The developer wrote a wrapper that chops results down, and it occasionally throws away the lines that explain the outage.

Claude Managed Agents has handled oversized tool results itself since May 19, 2026. When output from `agent_toolset` or from an MCP tool exceeds 100k characters (about 25k tokens), it is automatically spilled to a file in the sandbox. The model receives a truncated preview along with the file path, and it can read the full content from that file.

A 400k-character log therefore reaches the model as a preview, with the complete text still available in the sandbox. Since spilling is automatic, the developer can remove the lossy wrapper and let the MCP tool return its whole result.